**Worked example: formatting a hotel company's data pack**

Suppose an analyst uses the datapack-builder skill, from the investment-banking plugin in Anthropic's financial-services GitHub repository, to build a data pack for a hotel company. A data pack is a standardized Excel workbook of financial data meant for investment committee review.

First comes the choice of metrics. A hotel company falls under the skill's real estate and hospitality adaptation, so the workbook should capture properties, rooms and square footage, occupancy rates, Average Daily Rate (ADR), Revenue per Available Room (RevPAR), Net Operating Income (NOI), cap rates and the FF&E reserve.

Next, each row gets its format. The room count and the square footage are plain numbers with no $ sign. Occupancy and cap rates are percentages. ADR, RevPAR and NOI take currency format.

Before delivery, the displayed values are compared with the number conventions in the skill's final delivery checklist:

- Column headings for years read 2020, 2021, 2022, with no commas.
- Financial data shows a $ sign, as in $50.0 or $125.5.
- Operational metrics show none, as in 100 stores or 250 employees, and the same holds for the room count.
- An occupancy row reads like 15.0% or 25.5%.
- A negative NOI figure would appear in parentheses, as $(15.0) and not -$15.0.

The last step is naming and saving. The checklist requires the filename to follow this pattern:

```
CompanyName_DataPack_YYYY-MM-DD.xlsx
```

The finished workbook is saved to outputs under that name, with all quality control checks passed.